`md.MuData`, from the `mudata` package, builds the combined object in Step 3 of the MultiVI workflow in the scvi-tools skill of Anthropic's bio-research plugin. Once the RNA and ATAC AnnData objects have been preprocessed, their cell names are intersected again to ensure matching cells. The two subsets are then passed in a dictionary under the keys `"rna"` and `"atac"`.

```python
common_cells = adata_rna.obs_names.intersection(adata_atac.obs_names)
adata_rna = adata_rna[common_cells].copy()
adata_atac = adata_atac[common_cells].copy()

mdata = md.MuData({
    "rna": adata_rna,
    "atac": adata_atac
})
```